**`externalKeys` permissions on Claude Models on Google Cloud (Anthropic managed)**

The `externalKeys` IAM permissions manage an organization's encryption key registrations on Claude Models on Google Cloud (Anthropic managed). There are five:

```
externalKeys.create  POST /v1/organizations/external_keys
externalKeys.get     GET /v1/organizations/external_keys/{external_key_id}
externalKeys.list    GET /v1/organizations/external_keys
externalKeys.update  POST /v1/organizations/external_keys/{external_key_id}
externalKeys.delete  DELETE /v1/organizations/external_keys/{external_key_id}
```

`roles/claude.admin` is the single predefined role that includes them. Neither `roles/claude.user` nor `roles/claude.viewer` has any of the five, the read-only ones included.